**`unrestricted` networking and self-hosted environments: web tools unaffected**

`unrestricted` networking in Claude Managed Agents does not limit the `web_search` and `web_fetch` tools, and neither do self-hosted environments. The change of October 7, 2026, which made the environment's `allowed_hosts` list apply to those two tools, reached only one kind of setup: a cloud environment whose networking is set to `limited`. Agents in the other setups were outside the scope of that change.